**Does payroll still clear after the bills are paid?**

An owner weighing a batch of vendor payments needs to know what balance will be left and whether payroll can still be met. Claude is instructed to show both figures whenever `cash-flow-snapshot` data is available. Without that data, the instruction is to state the gap openly, since silence could suggest that the payments are affordable when nothing has confirmed it. This cash awareness rule appears in the Payment Run reference of the ap-processor skill, part of Anthropic's Small Business plugin.